Good mixing of systems (such as 10x and Smart-seq2) shows up as a high score computed on batch labels, while good preservation of cell types shows up as a low score computed on cell type labels. The score in both cases is the Local Inverse Simpson's Index, abbreviated LISI. This reading, higher is better for batch LISI and lower is better for cell type LISI, is the one stated in the scvi-tools skill's sysVI reference in the bio-research plugin of `anthropics/knowledge-work-plugins`.